Noor builds internal tools for a marketing agency and wants text above the message box showing what the current conversation has cost. Her first script fails in brand-new sessions.

The status line program in Claude Desktop on third-party (3P), version 4.4212.0 or later, receives one line of JSON on standard input with the session ID, model and session cost:

```json
{"session_id":"local_1f0c2a9e-7b3d-4c58-9a16-5e2d8b40c7f3","model":{"id":"claude-sonnet-5","display_name":"Claude Sonnet 5"},"cost":{"total_cost_usd":1.24}}
```

A field with no value is left out, so the program must handle a missing `model` or `cost`. Claude Desktop sends the cost only while `inferenceModelPricingEnabled` is on and the session has an estimate. Later versions can add fields, so Noor ignores those she doesn't use, and she never builds a file path from these values. Her macOS and Linux script exits silently without a cost:

```sh
#!/bin/sh
LC_ALL=C
export LC_ALL
cost=$(sed -n 's/.*"total_cost_usd":\([0-9.]*\).*/\1/p')
[ -n "$cost" ] || exit 0
printf 'Session cost (estimate): $%.2f\n' "$cost"
```